**My weather-API client uses `httpx`. Must it change too?**

*Same repo as our Claude code. We're taking the `anthropic` Python SDK from 0.x to 1.x, and I heard it dropped `httpx` for something else.*

Your weather client stays exactly as written. The SDK's own HTTP layer moved to `httpx2`, an API-compatible maintained fork of `httpx`, but `httpx` calls to other services are an unrelated use and are left unchanged.

The searches for `import httpx` and `from httpx` have a narrower purpose: they mark modules that *may* hand `httpx` objects to the Anthropic SDK. Open each matching module and check where its objects go. A module that passes them to the SDK is part of the upgrade, and one that only talks to another service is not. Keep `httpx` declared as a dependency while such code still uses it.